**The `results_url` field (Claude API Message Batches)**

`results_url` is a field in the response returned by the Claude API's Retrieve a Message Batch endpoint, shown below. Its role is to give access to the results of a Message Batch, which is a batch of Message creation requests. A client reads the field from that response and then makes a request to it in order to get the batch's results.

```
GET /v1/messages/batches/{message_batch_id}
```